# Operations memo: no weekend gap between batches

**To:** the data pipeline group
**About:** the schedule for Resumable Messages jobs on `claude-sonnet-5-5`

Our catalog job uses the Claude Message Batches API with Resumable Messages, a beta feature (header `resumption-2026-10-08`) in which a request can pause and hand back a token that continues the turn. The proposal to collect results on Friday and resubmit on Monday can't work, and this memo explains the replacement.

A resumption token lives for 24 hours, and the clock starts when the response that produced it completes. Part of that time may already be gone when the batch ends. What we control is the moment of creation: the token has to be valid when the new batch is created, and that is the only time it has to be.

The resubmission step will now trigger on batch completion:

1. Read the message of each `succeeded` result.
2. Select those where `stop_details.resumption` exists with `type` `available`.
3. Create a new batch that sends each `token` back.
4. When that batch ends, start again at step 1, until the turns end.

Two questions came up in planning.

*Can the cost check stay in front of step 3?* Yes. The token counting endpoint takes `resumption`, its total includes the incomplete block, and the token can still be used afterward. Keep the check automatic so that it doesn't eat into the token's lifetime.

*Can we stream the resumed requests to watch progress?* No. Streaming isn't supported in batches, so the requests in step 3 are sent unstreamed.